When Claude declines a question in a gardening app's pest control chat, the app currently pastes whatever came back into the window and leaves the user with nowhere to go. The developer is about to move from Claude Sonnet 5.5 to Claude Opus 5.6 and wonders whether this gap can wait.

It belongs in the migration. A declined request is a refusal, and the Claude Opus 5.6 migration checklist for Messages API code tells developers to plan for refusals and set up a fallback. That step holds for every starting model, Opus or Sonnet.

This app has one extra condition to watch. Code coming from Claude Sonnet 5.5 or Claude Sonnet 5.6 should replace any Sonnet model that it names as a fallback. Keeping the old Claude Sonnet 5.5 ID as the backup is therefore not the plan to ship.